`--api-key-stdin` and `--auth-token-stdin` are authentication flags of the Anthropic CLI (`ant`), one for an API key and one for an auth token, both named for standard input (stdin). Version 1.27.0, released on 2026-08-26, added them. That release also deprecated the flags that pass credentials as command-line arguments, known as argv.